The Lumin plugin for Claude, an e-signature and contract plugin on the Claude marketplace, has six tools for signature requests, which are requests sent out to have a document signed:

- `send_signature_request_on_lumin`
- `lumin_send_signature_request_from_template`
- `get_signature_request_on_lumin_by_id`
- `remind_signature_request_signers`
- `cancel_signature_request_on_lumin_by_id`
- `lumin_get_signature_request_file`

They make up six of the 16 tools shown in Lumin's marketplace listing.